A plant can come to believe that its morning report is being generated when nothing is generating it, and that happens when a plugin is treated as if it could trigger itself. Markdown skills shape how Claude works, but they are not a process that runs or wakes on a timer. This warning comes from `shared/scheduling.md` in Anthropic's Claude for Manufacturing plugin, which says for that reason that a plugin cannot schedule itself.